Archiving a workload identity federation rule from a shell takes no request body, so the curl command sends `Content-Length: 0` and puts the rule's ID in the URL. The `Authorization` header must carry an `org:admin` OAuth access token rather than an Admin API key, whatever the environment variable is called.

```bash
curl https://api.anthropic.com/v1/organizations/federation_rules/$FEDERATION_RULE_ID/archive \
    -X POST \
    -H 'Content-Length: 0' \
    -H 'anthropic-version: 2026-10-21' \
    -H "Authorization: Bearer $ANTHROPIC_API_KEY"
```

This command calls Archive Federation Rule, a beta endpoint of the Claude API.